The operations lead at a veterinary clinic sends a contractor a wish list for the clinic's Zoom Phone setup: different opening times, special treatment on public holidays, and a way for one vet's calls to reach another number. The contractor has to map these wishes onto the pieces of configuration that the API exposes.

Those pieces are called subsettings. The Zoom Plugin, a partner-built Claude plugin in the anthropics/knowledge-work-plugins repository, lists four common ones for Zoom Phone call handling in its phone skill reference:

- `custom_hours`
- `holiday`
- `call_handling`
- `call_forwarding`

The reference marks `call_forwarding` as user-focused, which fits the request about the individual vet. It calls these four the common subsettings and does not present them as the full set. It also recommends building small, typed patch payloads by subsetting, so the contractor would handle each wish as its own change.